**Reply to a learner following an old Claude API tutorial**

You wrote that your chatbot tutorial tells you to pick `claude-instant-1.2` and to adjust `temperature` until the replies feel lively. Both instructions are out of date, for separate reasons.

The model comes first. Claude Instant had three IDs, `claude-instant-1.0`, `claude-instant-1.1` and `claude-instant-1.2`, and all of them were retired on November 6, 2024. Retired means that the model is unavailable and requests to it fail. Anthropic recommends `claude-haiku-4-5-20251001` for any of the three, so put that ID where the tutorial names Instant.

The `temperature` step needs more than a new value. API version `2026-10-21` removed `temperature` along with `top_p` and `top_k`. If you use that version and see a 400 error on a request containing one of them, delete the parameter and steer the model through your prompt.

You may meet people whose code sends `temperature` without trouble. On API versions before `2026-10-21`, the error needs two conditions at once: the value is not the default, and the request goes to a Claude 4.7 or later model or to Claude Mythos Preview. Their results depend on which version, model and value they use.

You also asked which setting to use in place of `temperature`. Anthropic does not point to a substitute parameter. Its recommendation is to leave all three out and do the shaping with prompting. For your chatbot, that means writing what you want in words, for example: "Answer in a playful tone and vary how you open each reply."